# Design note: network paths of the local Microsoft 365 connector

**Scope.** This note describes traffic from a device running Claude Desktop on 3P with the local Microsoft 365 connector, a server process that the app runs on the device.

**Sign-in.** The user authenticates to Microsoft Entra on the device. For browser sign-in, the connector's Entra app carries the custom redirect URI `http://localhost`, added under **Authentication** through the **Mobile and desktop applications** card (Windows, UWP, and Console, not iOS / macOS) with the suggested URIs unchecked. Entra redirects to a listener on the same machine, so the sign-in response stays there.

**Data.** Microsoft Graph calls originate on the device, and Anthropic's infrastructure carries neither Microsoft 365 data nor tokens. Content that Claude reads enters the conversation, and the organization's inference provider receives the conversation.

**Allowlist.** These hosts need outbound HTTPS in addition to the base egress hosts:

| Host | Used for |
| - | - |
| `login.microsoftonline.com` | Entra sign-in |
| `graph.microsoft.com` | Graph data APIs |
| The tenant's SharePoint and OneDrive hosts | File downloads |
| `*.svc.ms` | PDF versions of Office documents |

GCC High and DoD use `login.microsoftonline.us` and `graph.microsoft.us` (or `dod-graph.microsoft.us` for `us-gov-dod`) in place of the first two rows.

**The wildcard row.** When the connector requests a PDF rendering of, say, a Word or PowerPoint file, Graph answers with a redirect, and Microsoft decides the destination host. Commercial tenants get a host under `*.svc.ms`. The rule belongs in the allowlist for all clouds, because Microsoft's endpoint lists place `*.svc.ms` alongside SharePoint and OneDrive for commercial and GCC, GCC High, and DoD tenants alike.